`inputResponses`, the `tasks/update` parameter that carries a client's answers to an asynchronous MCP task, is matched by key against the task's outstanding `inputRequests`. Under SEP-2663, the Tasks Extension proposal created 2026-04-27, a server SHOULD ignore any entry whose key is not currently outstanding. That includes keys that were never issued, keys already answered, and keys whose request has been superseded. A server MAY also accept a partial set, meaning a strict subset of the outstanding keys. The proposal is Final and historical, and the current Model Context Protocol specification is authoritative.